# Runbook: pointing a Kubernetes install of self-hosted Claude Managed Agents at Amazon Bedrock

Use this runbook when a self-hosted Claude Managed Agents server runs on Kubernetes and its model calls should go to Amazon Bedrock.

**1. Prepare the AWS account.** Enable every Claude model that your agents use. Grant the identity that will sign requests `bedrock:InvokeModel` and `bedrock:InvokeModelWithResponseStream` on those models and on the inference profiles you use. Also grant `bedrock:ListFoundationModels` and `bedrock:ListInferenceProfiles` on resource `*`. The server uses these two actions to read Bedrock's model lists, which lets agents use a model newer than the server's release. If you don't want the lookup, set `inference.list_models` to `false`.

**2. Edit the server's settings file.**

```yaml
inference:
  provider: bedrock
  region: us-east-1
```

**3. Deliver the credential.** No AWS variables pass through the server chart, and the same is true of Google Cloud and Azure variables. The credential therefore comes from workload identity, in which the cloud grants an identity to a Kubernetes service account. Create a service account that carries your cloud's workload identity annotation, which the chart's `values.yaml` names, and put the account's name in `server.serviceAccountName`. The server signs with whatever the AWS SDK's default credential chain finds on the host. A pod identity is one such credential, a task role is another, and on a workstation the chain can find `AWS_PROFILE` or `AWS_ACCESS_KEY_ID`.

**4. Restart the servers, then check the provider.**

A Docker Compose install differs in two steps. You pass each credential variable and file to the server, and if that edited `.env` or `docker-compose.yml`, you run `docker compose up -d`, since a restart leaves those files unread.